**A marketplace for scraping and automation tools**

Web scraping, crawling, data extraction and web automation are the four jobs covered by one marketplace of tools that has a plugin for Claude. In its Claude marketplace listing on claude.com, that marketplace is described as the world's largest for tools of this kind, a ranking that the listing states on its own authority. The marketplace making this claim is Apify, whose tools go by the name Actors.